An IT manager at an engineering firm is reviewing a dashboard that a colleague built. It shows a workspace as an entry belonging to a telemetry destination and labels it "covered". The manager doubts the label, since no spans from that workspace ever reach the destination.

The entry is a `TelemetryDestinationWorkspace` object from the Claude API, the type returned by the Add a Telemetry Destination Workspace endpoint. It represents a workspace on a destination's workspace list, and its meaning depends on the list's mode. Under `include`, the destination covers the listed workspace. Under `exclude`, the destination covers every workspace except that one.

Its fields are `type`, `created_at`, `telemetry_destination_id` and `workspace_id`, none of which states the mode. The dashboard has to take the destination's mode into account and show a listed workspace as not covered when that mode is `exclude`.